**Letting a paused self-hosted agent accept work again**

A paused agent on a self-hosted Claude Managed Agents server refuses new work. To return it to a `status.type` of `active`, which the response body shows, post to the agent's `unpause` path with the version and beta headers:

```bash
curl "$ANTHROPIC_BASE_URL/v1/agents/agent_local_011CYm1BLqPXpQRk5khsSXrs/unpause" \
  -sS \
  --fail-with-body \
  -X POST \
  -H "x-api-key: $ANTHROPIC_API_KEY" \
  -H "anthropic-version: 2026-10-21" \
  -H "anthropic-beta: managed-agents-2026-04-01"
```

If you authenticate with a single sign-on token, swap the `x-api-key` header for `Authorization: Bearer $ANTHROPIC_AUTH_TOKEN`.